A deployment that has no access to `api.anthropic.com`, or can't have a setup token, rules out the setup token option for Claude Enterprise MCP tunnel certificates. Evaluate the choices in order. If the certificate authority (CA) key must remain outside the deployment, bring your own server certificate: create a dedicated CA, then handle issuing and renewal. Otherwise, bring your own CA, accepting that its key sits in the deployment. The setup token is for cases where neither earlier choice fits, and it also puts the CA key in the deployment. The first two choices count as your own certificates.